**Incident channel transcript, annotated: Docker Compose MCP tunnel in Claude Enterprise**

A compromise response for an MCP tunnel starts with two people at once. An Owner (Owner or Primary Owner) archives the tunnel and handles the Owner steps. The engineer who runs the tunnel stack saves logs and runs the commands in each cluster and host. This fictional exchange shows the handoff.

**Owner:** I'm opening the Tunnels page to archive it.

**Engineer:** Saving logs from the deployment directory now.

```bash
(umask 077; docker compose logs --timestamps > ~/tunnel-logs.txt)
docker compose ls -a
```

**Engineer:** The list shows a second project, `legacy`, from this directory. It gets its own file.

```bash
(umask 077; docker compose -p legacy logs --timestamps > ~/tunnel-logs-legacy.txt)
```

*Note: log saving is capped at 1 minute, and each further install or project uses another file name. The `-p <name>` option goes before `logs`.*

**Engineer:** Logs saved. I'm holding until you confirm.

*Note: after the logs, the engineer continues only for an archived tunnel, apart from the check of each tunnel. If the stack stopped first, an attacker's tunnel client could be the only one connected.*

**Owner:** Archived.

**Engineer:** Stopping both projects. This cuts open calls.

```bash
docker compose down -t 0
docker compose -p legacy down -t 0
```

**Engineer:** Both are down. Copying the two log files to a safe system now.

*Note: the files can hold sensitive data. The copy must not delay the stop, so an unfinished copy is done right afterward.*